**Q: Why does `daily-production-report` read exports as well as the consolidated dataset? Is it double-checking the consolidation?**

It is not a check or a second opinion. In Anthropic's claude-for-manufacturing plugin, `daily-production-report` takes the consolidated dataset (the joined working file from the `data-consolidate` skill) as its primary input, and reads the plan, output and downtime exports alongside it. Each input supplies something different. The dataset gives the report the freshness picture and the classified mismatches, meaning the join failures already sorted into classes. The exports give it rows at their native grain. The contract treats this as a different case from `root-cause-capa` and `ncr-writeup`, which go to raw exports for things the dataset is not authoritative for.